**I'm new to this. I have an API key for our Microsoft Foundry resource and want one team to try Claude Desktop on 3P. Where does the key go?**

Put it in `inferenceFoundryApiKey`, which holds the API key for Microsoft Foundry inference. The setting is a string, available since version 1.2581.0. In the in-app configuration window, it is the **Azure AI Foundry API key** field, which you fill in with **Credential kind** set to **Static API key**.

An API key is the simplest way to start and suits a proof of concept or a single team. It is a shared, long-lived secret distributed in the managed profile, so it gives no per-user identity. Provide exactly one credential source in the configuration.